**Q: If I paste a CSV into Anthropic's Data Analyst plugin and ask for a dashboard, do I get one HTML file that I can open in a browser?**

That is what the plugin's README (anthropics/knowledge-work-plugins) shows in its illustrative workflow for the `/build-dashboard` command:

```
You: /build-dashboard Create a sales dashboard with monthly revenue, top products,
     and regional breakdown. Here's the data: [pastes CSV]

Claude: [Generates self-contained HTML file]
       → [Includes interactive Chart.js visualizations]
       → [Adds dropdown filters for region and time period]
       → [Opens in browser for review]
```

In this example, the user pastes CSV data and Claude generates a self-contained HTML file. The file includes interactive Chart.js visualizations and dropdown filters, here for region and time period, and Claude opens it in the browser for review. The sales scenario is an illustration.